**Key Terms in NDWA's Account of Ask Aya**

The National Domestic Workers Alliance (NDWA) represents nannies, house cleaners, and home care workers, and it built the AI support tool Ask Aya on Claude. Four ideas organize how its leaders explained the project in a Q&A with Anthropic.

**Invisibility.** Ai-jen Poo, NDWA's Co-founder and President, used this word for the condition that defines domestic work. No list or registry shows which homes are also workplaces, and, as she put it, "nobody knows you're working there except you and your boss." She said invisibility shapes the challenge of improving working conditions and organizing, which is why technology has been such a powerful tool for NDWA.

**Worker governance.** The term refers to control of the tool by the workers it serves. NDWA's council members and its board of directors are both elected from the membership. Poo stated the consequence directly: "My bosses are all domestic workers, elected from our affiliates. If they say no AI, it's no AI."

**Trust.** Poo called trust in institutions, government, and politics a big problem in the country, and she placed worker organizations like NDWA among the last institutions that working people do trust. On that basis she defended going without Ask Aya conversation data, which NDWA deletes after seven days, because the trust is worth more than anything.

**Dignity-driven AI.** NDWA coined this phrase for its approach. Chief Strategy and Impact Officer Alistair Stephenson said that it begins by asking "Whose life and work can this improve, and who gets to decide?" in place of "What can this technology automate?" He defined it as the use of technology to strengthen workers, support human connection, expand worker voice, and improve the quality of work.